**What's the worst case for a single prompt on self-hosted Claude Managed Agents 0.20.0? Finance wants to know whether an agent can fan out by itself.**

It can, if dynamic workflows are on, and they are on by default in 0.20.0. That release let any agent whose `multiagent` type is `multiagent_20261001` start a workflow run without being asked. One run can start up to 1,000 agents.

If you keep workflows enabled, limit what a run spends. If you haven't yet committed to 0.20.0, set `workflows.enabled` to `false`, because after the first workflow run you can roll back only by restoring a backup, which loses later writes.